**Can an assistant see invoices and nothing else?**

A university's IT director wants an office assistant to look up Claude invoices while the spending figures stay hidden. He opens the custom role editor on their Claude Enterprise plan expecting a checkbox for each page.

The Permissions tab works by area instead. Each admin permission area takes one of three levels:

- **No access:** the area doesn't appear in the member's organization settings.
- **Can view:** read-only access.
- **Can manage:** full read and write access, which includes view access.

Within an area, the role receives all of View or all of Manage, and individual pages or settings can't be granted or restricted. Invoices and usage spend both belong to Billing, so "Can view" shows the assistant both, while "No access" hides both. The level takes effect only if the assistant's role is set to "Custom."